**We trace our Go services with OpenTelemetry. Do I need to wrap every Claude API call in my own span to see the requests?**

Manual wrapping isn't needed to get request spans. The Anthropic Go SDK (`github.com/anthropics/anthropic-sdk-go/v2`) emits an OpenTelemetry span, a trace record of one operation, for each request that it sends. The condition is that your application registers an OpenTelemetry tracer provider.

Once that provider is registered, a request sent by a call such as `client.Messages.New` produces a span from the SDK itself. Delivering those spans to your observability platform takes its own setup, which Anthropic's guide "Set up OpenTelemetry with the Anthropic SDK" explains.